**Flag to turn on other languages in the Claude Messages API?**

*Can't find the switch. How do I enable multilingual mode in a Messages API call?*

Nothing needs enabling: in the Claude Messages API, multilingual support is always on. An ordinary request already handles non-English text, and Claude infers the response language from the conversation. For production, state the target language yourself, and the system prompt is the most reliable place for it. In the Python SDK:

```python
import anthropic

client = anthropic.Anthropic()

message = client.messages.create(
    model="claude-opus-5-6",
    max_tokens=1024,
    system="Always respond in French, regardless of the language the user writes in.",
    messages=[{"role": "user", "content": "How do I reset my password?"}],
)

print(message.content)
```

The `system` text here picks French as the reply language. It is a prompt instruction, and the multilingual capability was active with or without it.